**Q: I understood that MCP tasks under SEP-1686 solved getting partial results from a running test suite. Did I get that right?**

Only in part. SEP-1686, the Model Context Protocol Tasks proposal created 2025-10-20, said plainly that it did not fully support the test execution use case. The ideal there was polling driven by the host application for intermediate results, so that a client could be notified when a long-running tool completed.

The proposal did enable polling: a task wraps a request so that its state can be queried. It said the Task execution model could be extended to cover the rest as future work. SEP-1686 is a historical record of the experimental feature in the `2025-11-25` specification, so later protocol changes are not reflected in it.